In `block-dangerous-rm`, an example rule from the hookify plugin in anthropics/claude-plugins-official, the markdown body below the YAML frontmatter is the message shown when the rule's pattern matches. It warns about file deletion and lists three precautions:

```markdown
⚠️ **Dangerous rm command detected!**

This command could delete important files. Please:
- Verify the path is correct
- Consider using a safer approach
- Make sure you have backups
```